**Matching transcript detail to a view mode**

The Code tab of Claude Desktop offers three levels of transcript detail. Full text responses with tool calls folded into summaries come from the **Normal** view mode. For those summaries alongside Claude's thinking, there is a mode that stays out of the menu until Claude has done some thinking in the open session, and it is named **Thinking**. To see Claude's thinking together with each file read, tool call, and intermediate step, pick **Verbose**.